**`platform_workspace_external_storage_detached`**

The Claude Compliance API activity type `platform_workspace_external_storage_detached` (object `PlatformWorkspaceExternalStorageDetached`) records that External Storage was detached from a workspace. A detach happens in one of two ways: an update cleared or changed the workspace's storage, or the workspace was archived. In results from `GET /v1/compliance/activities`, the activity carries `external_storage_id`, the tagged ID of the detached External Storage, together with the `workspace_id` of the workspace it was detached from.